**Self-test: valid or invalid shapes in the Claude Messages API**

Each item shows a fragment for the `messages` array of the Claude Messages API (`POST /v1/messages`), followed by a verdict.

**1.** `{"role": "system", "content": "Answer briefly."}`

This shape is valid. The three roles are `user`, `assistant` and `system`, and a system message's `content` may be a string or an array of text blocks. The other two roles take the wider `MessageContentParam` type.

**2.** `{"type": "text_editor_code_execution_view_result", "content": "x", "file_type": "csv"}`

The `file_type` is wrong, because only `text`, `image` and `pdf` are defined. Leaving out `num_lines`, `start_line` and `total_lines` is fine, as all three numbers are optional.

**3.** `{"type": "text_editor_code_execution_create_result", "is_file_update": "yes"}`

`is_file_update` is a boolean, so a string does not fit.

**4.** `{"type": "text_editor_code_execution_str_replace_result"}`

This matches the definition. `lines` (an array of strings), `new_lines`, `new_start`, `old_lines` and `old_start` can all be omitted.

**5.** The object from item 4, placed directly in a user message's content array.

It needs its wrapper. The content block is `text_editor_code_execution_tool_result`, which has a `tool_use_id`, an optional `cache_control` and a `content` field. That field holds one of four objects: the view, create or string replacement result, or a `text_editor_code_execution_tool_result_error`.

```json
{"type": "text_editor_code_execution_tool_result",
 "tool_use_id": "srvtoolu_example2",
 "content": {"type": "text_editor_code_execution_str_replace_result"}}
```